`call.result()` wraps a tool's output as the answer to one tool call in the Anthropic Rust SDK (beta). To cover every call in a Claude API reply, use it inside a `map` over `reply.tool_uses()`, after `call.parse_input()?` has turned the input into its Rust type. Collecting into `anthropic::Result<Vec<_>>` and applying `?` leaves a vector of results.

```rust
let results = reply
    .tool_uses()
    .map(|call| {
        let GetWeather { city } = call.parse_input()?;
        Ok(call.result(format!("It's sunny in {city}")))
    })
    .collect::<anthropic::Result<Vec<_>>>()?;
```